**Incident review: a well-placed breakpoint that stopped producing cache hits**

*Setup.* An inventory assistant on the Claude API runs Claude Haiku 4.5 with thinking on, so responses include thinking blocks that hold the model's reasoning. The team used prompt caching and set a cache breakpoint, the marker up to which content is cached, on each `tool_result` message.

```text
User:      How many blue chairs are in stock?
Assistant: [thinking 1] [tool_use]
User:      [tool_result, cache breakpoint]
Assistant: [thinking 2] [text]
User:      And red ones? [cache breakpoint]
```

*Symptom.* The request that added "And red ones?" got no hit on the history cached at the `tool_result`.

*Cause.* By default, Claude Haiku 4.5 keeps thinking only for the turn in progress. The follow-up question was a user message that wasn't a tool result, so the earlier thinking was stripped. The team had assumed that only thinking 2, the newest block, would go. Every earlier block is removed, including thinking 1, which was written ahead of the tool call.

*Why the breakpoint didn't help.* A thinking block is cached as part of the content before a later breakpoint. Thinking 1 sat before the `tool_result`, so removing it changed that content. The messages cache misses from the first thinking block onward, wherever the breakpoint is. The cache for tools and the system prompt was kept.

*Scope.* The same default applies to Claude Sonnet 4.5, Claude Opus 4.1, Claude Opus 4, and Claude Sonnet 4 on platforms that still serve them.

*Options.* Thinking block clearing can change the default in either direction. A model such as Claude Haiku 5.5 keeps thinking from all earlier turns, which allows cache hits across a conversation and uses more of the context window.